**Q: I'm budgeting for Claude Code seats. What subscription tiers does the ROI guide in Anthropic's monitoring repo compare, and who is each one for?**

Kashyap Coimbatore Murali's Claude Code ROI guide (`claude_code_roi_full.md` in the anthropics/claude-code-monitoring-guide repository) compares three subscription plans. Claude Pro is listed at $20/month with 1x usage limits and is aimed at individual developers who want a predictable cost. Claude Max 5x costs $100/month and suits heavy users who send 50-200 Claude Code prompts per 5 hours. Claude Max 20x costs $200/month and is meant for power users who send 200-800 Claude Code prompts per 5 hours. The guide adds in a footnote that annual discounts may be available for subscription plans.